**Which plugin count limits are negotiable?**

*Vendored dependencies push our plugin to roughly 6,200 small files, only 30 MB altogether. Is that a dead end?*

As it stands, the upload is refused. The Claude Enterprise Plugins API allows 5,000 files per upload regardless of how small they are, alongside a separate cap of 200 MB for all files uncompressed. Your 30 MB is fine, and the file count is what fails.

Anthropic can raise the 5,000-file limit, so trimming the dependencies is not the only route. It can also raise the limit of 1,000 plugins in one marketplace. That count includes plugins the Plugins API does not list, so a marketplace can be fuller than `GET /v1/organizations/plugins` shows.